Ravi, a platform engineer, reviews teammates' changes to Claude Code settings files and keeps catching misspelled option names in the block that isolates shell commands. He is writing a small lint script and needs the exact names that block accepts.

The block is the `sandbox` object, which isolates the Bash commands Claude runs from the filesystem and network on macOS, Linux, and WSL2. It accepts these keys:

```text
enabled
failIfUnavailable
autoAllowBashIfSandboxed
excludedCommands
allowUnsandboxedCommands
enableWeakerNestedSandbox
enableWeakerNetworkIsolation
allowAppleEvents
allowNestedUserNamespaces
bwrapPath
socatPath
ignoreViolations
ripgrep
```

It also holds three nested objects: `filesystem`, `network`, and `credentials`. Entries such as `allowWrite` and `denyRead` sit inside `filesystem`, and `allowedDomains` sits inside `network`, so Ravi's script checks those one level down. Because `sandbox` is allowed in user, project, local, and managed settings, he runs the check on all four kinds of file.